**`httpx2` for calls to `auth.claude.com`**

`httpx2` is an HTTP client that comes with the Anthropic Python SDK. It can make the OAuth calls in Linked billing (Claude Platform OAuth, beta), which must go out as plain HTTP requests because no Anthropic SDK covers `auth.claude.com`. One such call is the pushed authorization request, which sends an approval's details from your back end. Here `payload` holds its JSON fields:

```python
import httpx2  # comes with the Anthropic SDK

response = httpx2.post("https://auth.claude.com/v1/oauth/par", json=payload, timeout=10)
if not response.is_success:
    raise RuntimeError(f"Request failed: {response.status_code} {response.text}")
```